A replayed script has been observed putting geometry into a document that appeared empty, and an open document belongs to the user in any case. For those two reasons, Claude for Manufacturing does not treat an empty open document as a place to build. Customer files and documents with other contents are ruled out too. A fresh document is created under the pattern `<inquiry>_L<line>_<part>_R<rev>` and its name is reported back. This is the rule for create-from-scratch work in `rfq-to-quote` step 7.